A consultancy built its own extension for Claude Desktop and approved it for its staff. A partner agency, which has a separate organization, now asks whether its people can simply use that approved copy too.

They can't. The consultancy's Owner uploaded the extension as a custom extension (an MCP Bundle, or .mcpb file) and added it to the desktop extension allowlist, the list of permitted extensions that Owners and Primary Owners of Team and Enterprise plans manage. An allowlisted custom extension is scoped to the specific organization that allowlisted it and can't be used across other organizations. Clicking "Add to team" under Organization settings > Connectors > Desktop enabled it for the consultancy's own team only.